**Q: First time calling the per-user token report in the Claude API. Is the version header mandatory, and what comes back at the top level?**

On `GET /v1/organizations/analytics/user_usage_report`, the `anthropic-version` header is optional. The JSON response has five top-level fields: `data`, `data_refreshed_at`, `has_more`, `next_page` and `organization_id`. The last one is the ID of your organization.

```bash
curl -G https://api.anthropic.com/v1/organizations/analytics/user_usage_report \
    -H 'anthropic-version: 2026-10-21' \
    -H "Authorization: Bearer $ANTHROPIC_API_KEY" \
    -d 'starting_at=2026-09-01T00:00:00Z'
```

The endpoint is available to organizations on a Claude Enterprise plan and requires an API key with the `read:analytics` scope. It is also a legacy report, so a new integration should use `GET /v1/organizations/analytics/usage` in the Usage and Cost Analytics API instead.